At the end of each term, a university teaching assistant named Hana tidies up the agent runs that her course tool created. Her script already knows how to delete a run, and she wonders whether there is also a call for filing one away, or whether deletion is the only choice.

The beta Sessions API on the Claude platform has an operation for this, Archive Session, and it is a separate endpoint from Delete Session:

```
POST   /v1/sessions/{session_id}/archive
DELETE /v1/sessions/{session_id}
```

Archiving uses the `POST` method with `/archive` added after the session's ID. Deleting uses the `DELETE` method on the session's own path, with no suffix. Hana adds a second function to her script that sends the `POST` request to the `/archive` path, and she keeps the `DELETE` function for runs that she wants deleted.